**Five starting options after a policy gap analysis**

Five default options are available at the end of a regulation-versus-policy gap analysis: draft the X, escalate, get more facts, watch and wait, or something else. They are not fixed. The instruction is to adapt them to the diff that was just produced, using the defaults only as a place to begin. Together they form the next-steps decision tree, from which the lawyer picks. Claude is directed to end with this tailored tree by the policy-diff skill, part of the regulatory-legal plugin in Anthropic's claude-for-legal repository on GitHub.